A software lead at a hotel chain has one AI agent answering guest questions, and it works well. A colleague urges her to replace it with an elaborate team of agents so the company will not fall behind.

Anthropic's "Building Effective AI Agents" guide gives her a test. It advises that an agent architecture should evolve with needs: start simple, measure everything, and add complexity only when it delivers measurable value. Simple systems, it notes, are cheaper to run, easier to debug, and give clear metrics tied to business outcomes.

The guide defines the best architecture as the simplest one that meets today's requirements while providing a path to tomorrow's capabilities. Applying that, she would measure how the current agent performs, check that the design leaves room to add agents later, and ask her colleague which measurable gain the larger system would deliver.